Kwame, a test engineer, wants a quick check for unreliable tests, but his agent tends to wander through many lookups before answering. He was about to write counting logic in his script.

The Claude Cookbook's Observability Agent notebook (September 12, 2025) took a lighter route: it put the limit in the prompt as an ordinary sentence. After asking for the CI status of facebook/react, the follow-up through the cookbook's Python `send_query` helper (from `observability_agent.agent`) was:

```python
result2 = await send_query(
    "Are there any flaky tests in the recent failures? You can only make one tool call.",
    continue_conversation=True,
)
```

In that run the agent made one call, to `mcp__github__search_issues`, a tool from the GitHub MCP (Model Context Protocol) server. The limit is a plain-language instruction inside the prompt, so Kwame can try the same wording in his own questions.